Security posture attestations survive calls to the Compliance API endpoint that reports them. `GET /v1/compliance/organizations/{organization_id}/security_posture` returns an entry for most of an organization's security controls, and the `attestation` field of each entry holds the control's attestation or `null`. The call re-evaluates the controls but never ends an attestation. A `null` in that field is not the effect of an earlier read, and it also does not prove that nobody attested.